# How to check each response on a Claude message thread that uses fallbacks

Server-side fallback lets another model answer when the model you requested refuses. On the Claude API it works with message threads (beta), which store a conversation server-side so that you send only new messages. A thread holds a single model, so a turn written by a fallback model reaches you normally but is never stored, and its `id` cannot be continued. Run this routine after every response.

1. Read `stop_reason`. For `"refusal"` or `"schema_enforcement_failed"`, stop and follow the recovery for that case before looking at anything else.
2. Search `usage.iterations` for a `fallback_message` entry. When streaming, take it from the final `message_delta` event.
3. With no such entry, continue normally by sending the new messages and this field:

```json
"thread": {"type": "continue", "previous_message_id": "<previous id>"}
```

4. With an entry, a fallback model produced the response. Send the whole conversation, that response and your next message included, using the field below. Keep the `server-side-fallback-2026-07-01` beta header on this request.

```json
"thread": {"type": "create"}
```

5. Apply the same routine to the new response. Once a response has no `fallback_message` entry and neither of those stop reasons, continue the new thread from its `id`.

Decide about `fallbacks` when you create the thread. The parameter belongs on all of a thread's requests or on none of them. You may alter its value from one request to the next, but introducing it or removing it on a continue request produces a 400 error with the code `thread_fingerprint_mismatch`.